**Fill in the blanks: starting a Claude tool run on an MCP session in Go**

The listing uses Anthropic's Go SDK and its beta tool runner, which handles the tool use loop automatically. Assume that `client`, `ctx` and the request parameters `params` exist, that `mcpsdk` is an alias for `github.com/modelcontextprotocol/go-sdk/mcp`, and that `tools` is filled from the session where the comment says so.

```go
mcpClient := mcpsdk.____A____(&mcpsdk.Implementation{Name: "my-app", Version: "1.0.0"}, nil)
session, err := mcpClient.____B____(ctx, &mcpsdk.CommandTransport{Command: exec.Command("mcp-server")}, nil)
if err != nil { log.Fatal(err) }
____C____

// tools: one mcp.NewBetaTool(mcpTool, session) per server tool

runner := client.Beta.Messages.____D____(tools, anthropic.BetaToolRunnerParams{BetaMessageNewParams: params, MaxIterations: 5})
message, err := runner.____E____(context.Background())
```

**Answer key**

**A** is `NewClient` and **B** is `Connect`. The first builds the MCP client, and the second returns the session.

**C** is `defer session.Close()`, placed directly after the connection succeeds. The session handed to `mcp.NewBetaTool` must remain open until the runner has finished, so the run belongs inside the function that holds this `defer`.

**D** is `NewToolRunner`. No MCP-specific constructor is needed, because converted tools form an ordinary `[]anthropic.BetaTool`.

**E** is `RunToCompletion`, the one-shot method that runs until Claude produces a final response.

**Follow-up question:** which calls would replace D and E in other designs? A program that processes every message in the conversation iterates with `All()`, and one that advances a single step at a time calls `NextMessage()`. A streaming program builds the runner with `NewToolRunnerStreaming()` and reads it with `AllStreaming()`.